**Looking up Retool folders, environments and the organization from Claude**

Folders, environments and the organization of a Retool workspace are reached from Claude through five tools, all with list or get in their names. For folders the pair is `retool_list_folders` and `retool_get_folder`, and for environments it is `retool_list_environments` and `retool_get_environment`. The fifth, `retool_get_organization`, stands alone for the organization. They come with the Retool plugin in the Claude marketplace.